**Q: I've got my own browser automation and want Claude to drive it. Must I hand-write the loop that passes tool calls back and forth?**

In Python or TypeScript, the SDK can run that loop. Python SDK 1.12.0 and TypeScript SDK 0.132.0, announced October 7, 2026, added beta classes for the browser use tool and for the computer use tool.

The work divides like this. You subclass the class you need and implement one method per tool, calling into your own browser or desktop automation. The SDK then handles the tool loop, applies the URL and file policies you set for the browser, and invokes your approval callback. The automation layer is still yours to supply, since your methods are what act on the browser or desktop.